`peer-video-state-change` is the event that drives video rendering in the Zoom Video SDK for Web. In the handler shown by the Zoom plugin's singleton hierarchy guide, the payload supplies `action` and `userId`. When `action === 'Start'`, the code awaits `stream.attachVideo(userId, VideoQuality.Video_360P)` and appends the returned element to a container; for any other action it calls `stream.detachVideo(userId)`.

```javascript
client.on('peer-video-state-change', async (payload) => {
  const { action, userId } = payload;
  
  if (action === 'Start') {
    const element = await stream.attachVideo(userId, VideoQuality.Video_360P);
    container.appendChild(element);
  } else {
    await stream.detachVideo(userId);
  }
});
```